A logistics company's workspace owner wants only the eight people in the creative team to build designs, not all two thousand employees. On Claude Enterprise plans with custom roles, this is done per role. Beyond the switches in Organization settings > Artifacts, each role also needs the matching permissions, which the role editor lists under Artifacts. Granting them to the creative team's role turns on artifacts for just the people who use Claude Design.

Roles also affect the move from standalone Claude Design (claude.ai/design): a design system can't move if its owner's role doesn't include design systems, so she checks those owners' roles first. Custom roles control who can create and move design systems, but they don't hide design systems that are shared with everyone in the organization.